**`low` came out four cents cheaper on average than `medium` in my Claude API eval. Can I put that in the report as the winner?**

Not from one run. In a Claude API effort sweep, a few cents of mean cost or a task or two of pass rate falls within single-run noise, so your gap doesn't yet separate the two `output_config.effort` levels.

The remedy is repeat trials, and only at the settings still in contention, here `low` and `medium`. Those trials bill tokens like any other request, so present them with their cost: report that the two levels are too close to call, say what the extra runs would cost, and let whoever owns the budget decide whether to run them.